**Q: Hi! First week on the team, and I've been handed the job of pulling Claude API calls out of our `limited` Managed Agents sandboxes. Where do I even begin?**

Begin with an inventory. For Claude Managed Agents (beta), look through four places that your sessions use: files, repositories, agent prompts and deployments. Three strings expose API keys and Claude Code routine tokens:

```bash
grep -rnE 'ANTHROPIC_API_KEY|sk-ant-|claude_code/routines' .
```

Access tokens and self-hosted worker credentials have their own search strings, so add those as well. Next, review your vault credentials for API keys from any Claude organization, including your own. A list of keys is only half the result: for each one, track down the sandbox code that calls the Claude API with it, since those calls are what you will sort and move.